**`AWS_BEARER_TOKEN_BEDROCK` behind a gateway**

`AWS_BEARER_TOKEN_BEDROCK` holds an Amazon Bedrock API key. When it is set, Claude Code sends that key as the `Authorization` header in place of your gateway token. Setting `CLAUDE_CODE_SKIP_BEDROCK_AUTH`, the variable that stops Claude Code from signing requests with cloud credentials, does not prevent this. So if you route Claude Code to Amazon Bedrock through an LLM gateway (a proxy your organization runs to the model provider) and that gateway issues its own credential, leave `AWS_BEARER_TOKEN_BEDROCK` unset.